**At what point is a cosign failure on an MCP tunnel release (Claude Enterprise) worth escalating to Anthropic, and what should I rule out myself?**

For `no signatures found`, rule out three things first:

- cosign is version 3 or later.
- The address is the public one on `us-docker.pkg.dev`.
- The digest matches the published MCP tunnel releases.

Verify again after those checks. If cosign still prints `no signatures found`, contact your Anthropic account team. Contact them too for any other error, apart from `tuf refresh failed`, which you fix yourself by allowing the connection to `tuf-repo-cdn.sigstore.dev` or verifying from another machine. While verification is failing, don't install or run the chart or image.